Example SQL for retention by cohort, conversion through a funnel, removing duplicate rows, window functions and readable multi-step queries built from CTEs (common table expressions) is collected under the heading "Common SQL Patterns". The same file carries a Databricks SQL reference in three parts: functions for dates and times, features of Delta Lake, and tips on performance. That file is the `sql-queries` skill, which Anthropic publishes in the data plugin of its knowledge-work-plugins GitHub repository.